**Study notes: one round trip of the computer use agent loop**

Implementing Claude's computer use tool yourself has four steps: set up a computing environment with a display, write a handler for each action type, process Claude's tool calls, and put the handling and processing inside an agent loop. These notes follow the last two steps for `computer_toolset_20260801` in Python, where each action (`screenshot`, `type` and so on) is a member tool.

**Pick out the calls.** Iterate over `response.content` and skip any block whose `type` isn't `"tool_use"` or whose `toolset_name` isn't `"computer"`. If the request declares other tools, send their calls down a separate route at this point.

**Run and answer.** Pass `block.name` and `block.input` to your handler, here `handle_computer_action`, and build a result:

```python
tool_results = []
for block in response.content:
    if block.type != "tool_use" or block.toolset_name != "computer":
        continue
    tool_results.append({
        "type": "tool_result",
        "tool_use_id": block.id,
        "toolset_name": "computer",
        "content": handle_computer_action(block.name, block.input),
    })
```

This sketch shows only the successful path. A full version also catches errors and skips the later actions in a turn after the first failure. Whatever the handler returns becomes `content`, which may be a string or a list of content blocks such as a screenshot image. Success or error, the result keeps `"toolset_name": "computer"`.

**Send and repeat.** Return the `tool_result` blocks to Claude and process the new response the same way. The exit condition is a response with no member tool calls in it.

*Self-check.* A response holds one text block and no `tool_use` blocks. What does the loop do? It ends, because there are no member calls left to run.